Kenji inherited a budget sheet from a colleague who left. One total seems a little low, and next year's column contains this formula:

```
=A1*1.05
```

Both problems fall under the formula-level checks of the audit-xls skill, found in the earnings-reviewer plugin of Anthropic's anthropics/financial-services repository. These checks run at every scope, whether Kenji asks for a selected range, one sheet or the whole workbook.

The formula above contains a hardcode, a number typed inside a formula: the `1.05` should be a cell reference. His low total could be an off-by-one range, a `SUM` or `AVERAGE` that misses the first or last row. The skill also tells Claude to look for formula errors (`#REF!`, `#VALUE!`, `#N/A`, `#DIV/0!`, `#NAME?`) and for inconsistent formulas, meaning any formula that breaks the pattern of its neighbors in a row or column.